Forty cartons of yoga mats are stacked in Tomasz's garage, and he has never sent stock to Amazon's warehouses before. He knows the process has many steps and worries about missing one between boxing the goods and confirming that they shipped.

The skill for this job is `fba-inbound-management`, part of the Amazon Selling Partner plugin, a beta plugin on the Claude marketplace that connects an Amazon Seller Central account to Claude. Its listing says the skill guides a seller end-to-end through sending inventory to Amazon's fulfillment network. The stages it names include:

1. Creating an inbound plan
2. Packing
3. Placement
4. Transportation
5. Delivery windows
6. Shipment confirmation

Because the guidance runs from the inbound plan through to the confirmed shipment, Tomasz can use one skill for the whole process. The plugin's listing also states that the seller reviews and approves every action.